Tabbing through the account page of a genealogy site, a developer notices that the enlarged "Link your Claude account" button has a highlight no thicker than before, and suspects a mistake.

That is the intended behavior of the Claude button in Claude Platform OAuth, a beta that can change and might not suit production. Its focus style uses fixed pixel values:

```css
.claude-button:focus-visible {
  outline: 2px solid var(--claude-button-text);
  outline-offset: 2px;
  box-shadow: 0 0 0 2px var(--claude-button-fill);
}
```

The result is a 2-pixel outline in the button's text color, drawn 2 pixels out from the button, with a 2-pixel ring in the fill color around the button. Because both colors are variables, they follow the light or dark version. The focus outline and the border are the only sizes that don't scale with the button's font size.